**I expected YouTube cookies on Anthropic's sites to count as marketing. Do they? And how long do they stick around?**

Anthropic lists its YouTube cookies under Necessary cookies, the category that cannot be refused, and not under Marketing cookies. There are seven, all third-party cookies on .anthropic.com and .claude.com. Four last 6 months: `__Secure-ROLLOUT_TOKEN` and `VISITOR_PRIVACY_METADATA` (functionality), `__Secure-YNID` (support preferences) and `VISITOR_INFO1_LIVE` (security advertising). Two security cookies, `__Secure-YEC` and `__Secure-YENID`, last 13 months. The remaining one, `YSC`, is also a security cookie and lasts only for the session.